# The Three Service Tiers of the Claude API

A service tier is the class of service under which the Claude API handles a request. Anthropic offers three tiers so that an application can balance availability, performance and predictable costs.

**Standard** is the default for all API requests. It suits both piloting and scaling everyday use cases. Availability is best-effort: the API prioritizes a standard request alongside all other requests.

**Priority Tier** is open only to organizations that already hold a capacity commitment. The API puts requests in this tier ahead of all other requests, which helps minimize "server overloaded" errors even at peak times.

**Batch** is best for asynchronous workflows, either those that can wait or those that benefit from running outside your normal capacity.

## Current status

Service tiers are a legacy feature. Anthropic no longer sells Priority Tier capacity commitments, so an organization without one cannot buy its way into the tier. An organization with an existing commitment can go on using Priority Tier through its contract end date. Teams that need guaranteed capacity should contact Anthropic sales.

## Supported models

On the Claude API, service tiers are supported for seven models:

- `claude-fable-5`
- `claude-opus-4-8`
- `claude-opus-4-7`
- `claude-opus-4-6`
- `claude-opus-4-5-20251101`
- `claude-sonnet-4-6`
- `claude-haiku-4-5-20251001`